**The `target` object of a federation rule**

`target` is a nested object on the federation rule in the example response of the Claude API's beta List Federation Rules endpoint (`GET /v1/organizations/federation_rules`). In that example it has `type` set to `"service_account"`, a `service_account_id` beginning with `svac_`, and a `service_account_name`:

```json
"target": {
  "service_account_id": "svac_01SDCCSbTxrXDpWc1phhtcfK",
  "type": "service_account",
  "service_account_name": "service_account_name"
}
```

The name value shown here is a placeholder.